**Does OpenTelemetry tracing in the Anthropic SDK only work with certain Claude models?**

*I want spans for my Claude calls, but half my traffic goes to claude-haiku-4-5-20251001 and the rest to claude-opus-5-6. Do I need to move everything to the newer model first?*

No migration is needed. SDK tracing, the feature in which the Anthropic SDK emits an OpenTelemetry span for each request it sends, is available on every Claude model. Requests to `claude-haiku-4-5-20251001` and requests to `claude-opus-5-6` can both be traced, so pick models for other reasons. The SDK creates the spans inside your application, and your application's OpenTelemetry exporter delivers them to your observability platform. If no spans show up, check the setup: register the tracer provider before the first call, and confirm that `ANTHROPIC_OPEN_TELEMETRY` isn't `false`.